**Keeping Microsoft 365 traffic off Anthropic's servers in Claude Desktop**

*Claude Desktop, third-party inference. Any way to connect Microsoft 365 without Anthropic in the middle?*

Use the local Microsoft 365 connector. It is built into the desktop app, runs on each user's device, and calls Microsoft 365 directly from there. Neither Microsoft 365 data nor tokens go through Anthropic's infrastructure, unlike the Anthropic-hosted remote connector, where data transits Anthropic's servers.

One caveat applies regardless: the content Claude reads does leave the device afterwards. An email or document that Claude opens becomes part of the conversation, and the conversation goes to your organization's inference provider. The local connector changes the route to Microsoft 365, not where the conversation is processed.